A desktop editor plugin written by Anneliese launches local Model Context Protocol (MCP) servers and talks to them over the STDIO transport. It supports both a stateless protocol version and a legacy one. She copied the trick from her HTTP code, sending an ordinary request and watching for an error, and now wonders whether it holds up locally.

It does not carry over. MCP proposal SEP-2575, "Make MCP Stateless" (created 2025-06-18, status Final), states that a STDIO client cannot rely on a per-request error to detect the server's version. A client that supports both a new version, which needs no initialization, and a legacy version that requires the `initialize` handshake SHOULD probe first with `server/discover`, the discovery RPC, to determine which version to use.

Clients that support only new-style versions can skip the probe. Anneliese checks the current MCP specification too, because the SEP omits changes made after finalization.